Beatriz runs a nightly script that continues one particular Claude Code conversation about her shop's inventory reports. She gave the conversation a readable label and would like the script to refer to it by that label.

Claude Code 2.1.101 (April 10, 2026) improved `claude -p --resume <name>` to accept session titles. Here `-p` runs Claude Code in print mode, and `--resume` picks up an earlier session. The titles that it accepted were those set via `/rename` inside a session or via the `--name` flag.

Beatriz had titled her session `inventory-reports` with `/rename`, so on version 2.1.101 or later her script could put that title in the place of `<name>`:

```bash
claude -p --resume inventory-reports
```

A title assigned with `--name` worked in that position too.